**Recommended use of `allowed_callers`: one caller for each tool**

For `allowed_callers`, the recommended setting in programmatic tool calling on the Claude API is a single entry: `["direct"]` or `["code_execution_20260120"]`. The field tells Claude which contexts can call a tool, and one value gives supported models such as `claude-opus-5-6` clearer guidance on how best to use it. The combined form `["direct", "code_execution_20260120"]` is valid but is not the advised choice. The decision is made tool by tool, so one request can mix both kinds.

```json
[
  { "name": "query_database", "allowed_callers": ["code_execution_20260120"] },
  { "name": "send_summary", "allowed_callers": ["direct"] }
]
```

Descriptions and input schemas are omitted from this excerpt.